**Q: Which kinds of output can I view directly in Claude Science?**

Claude Science has built-in scientific renderers that natively display five kinds of scientific object: protein structures, DNA sequences, multiple sequence alignments, genome tracks and small molecules.

Alongside those, the app displays more general formats, namely spreadsheets, interactive HTML, PDFs and notebooks. It also offers live LaTeX and Markdown for manuscript editing. A scientist can therefore inspect an alignment or a protein structure in the same app used to edit the manuscript.